**Runbook: rehearsing a live demo of async tools**

Use these steps before you show an audience the Python client from the Claude Managed Agents async tools tutorial (beta, header `managed-agents-2026-04-01`). The demo uses a release agent on `claude-opus-5-6` with a custom tool named `deploy`. The client asks for a deploy, runs it on a background thread, and requests a release note while the deploy is in progress. You want viewers to see the draft arrive while the call is still open.

1. **Find the stand-in.** `run_deploy` takes the place of real deployment code and pauses for just 2 seconds. That pause is short enough for the deploy to finish before the agent writes its draft, which hides the overlap you want to show.

2. **Lengthen the pause to 60 seconds.** The longer sleep gives the draft time to come first:

   ```python
   def run_deploy(tool_input: dict[str, object]) -> str:
       time.sleep(60)
       if "branch" not in tool_input:
           raise ValueError("branch is required")
       return "Deployed to staging."
   ```

3. **Create a new session.** The rerun needs a fresh session with async tools turned on. Put its ID, which starts with `sesn_`, in `session_id`.

4. **Prepare talking points in place of a fixed script.** With this `claude-opus-5-6` agent, the messages are phrased differently from one run to the next, and their sequence changes too. A slide that quotes your rehearsal output may not match what appears on screen.

5. **Plan for a gap.** The printed messages usually contain the release note draft and the outcome of the deploy, but a run can lack one of them. Decide in advance what you will say if that happens.

Leave `deploy` on the `always_allow` permission, the default for a custom tool created through the API, because this program does not check a call's permission outcome.